**Q: Claude Fable 5.1 keeps running commands to "show" my users output, but my UI collapses tool results. How do I stop that?**

Tell the model that the output is hidden; otherwise Claude Fable 5.1 might run commands to display things your users never see. Every time you send back tool output that your UI hides, follow it with a turn-scoped system message. This beta feature (header `mid-conversation-system-clear-at-2026-08-21`) is a `role: "system"` entry in `messages` with `clear_at: "next_user_message"`. Use a note like this:

```text
Only you see that command's output — the user's terminal shows at most a few lines of it. If the user needs to read any of it, put it in your reply.
```